Events emitted while a Claude Managed Agents client was disconnected will not reappear on a newly opened SSE stream, because that stream never replays. A client recovers them by combining two sources each time it connects or reconnects. It starts the live feed first, at `GET /v1/sessions/{id}/events/stream`, and afterward retrieves the session's events from `GET /v1/sessions/{id}/events`. Anything present in both is dropped by comparing event IDs, and only then does normal handling continue. The pattern is known as reconnecting with consolidation.